Marisol runs an internal HR assistant built on the Claude API. Its company handbook stays the same all day, while each employee's chat is over quickly. She would like the handbook kept ready longer than the chat history.

Explicit prompt-cache breakpoints fit this need. A breakpoint is a `cache_control` marker that ends a reusable part of the prompt, and a developer can place up to four. They are useful for mixed TTLs (time to live, meaning how long cached content lasts): a 1-hour cache on persistent content such as the handbook, and a 5-minute cache on ephemeral content such as conversation history. Auto caching supplies only one sliding breakpoint, which gives less control.

The durations are priced differently. A five-minute cache write costs 1.25× the normal input rate, and a one-hour write costs 2×.